A high school chemistry teacher wants an interactive study tool inside claude.ai with several screens, a quiz that remembers each answer, and dialogs and tabs. She wonders whether Anthropic has published anything for building something this involved. The web-artifacts-builder skill, in the anthropics/skills repository on GitHub, covers this case. A skill is a folder of instructions, scripts and resources that Claude loads to handle a specialized task. This one is a suite of tools for creating elaborate, multi-component claude.ai HTML artifacts with React, Tailwind CSS and shadcn/ui. Its description limits it to complex artifacts that need state management, routing or shadcn/ui components. Her quiz needs state and her screens need routing, so it qualifies. A single page showing a periodic table would be a simple single-file HTML/JSX artifact, which the skill is not meant for.